The verb library in the QuickDesign skill's avatar reference (anthropics/claude-plugins-community) lists openings that trigger compose-style behavior, where the image model renders a new picture instead of editing the avatar photo. For user-generated-content (UGC) work they are to be avoided unless the setting changes:

- "Compose a vertical 9:16 frame..."
- "Generate a UGC creator selfie video frame..."
- "Create an image of..."
- "Render a scene where..."
- "Produce a photo-realistic..."
- "Build a composition..."